A month-end close task counts as Complete only when it is finished and has been reviewed or approved. Work that is under way is In Progress, or At Risk if it may miss its deadline. When a dependency, missing data or some other issue prevents a task from going forward, it is Blocked, and a task that has yet to begin, perhaps because it is waiting on dependencies, is Not Started. These five status definitions come from the close-management skill, which is part of the finance plugin in Anthropic's knowledge-work-plugins repository.